**Q: Do I need to track down a separate connector before the PaidSync plugin can reach my ad accounts?**

No, the PaidSync plugin for Claude brings its own. The connector is the component through which Claude reaches outside accounts, and the one included with this plugin is the PaidSync connector, which connects to `mcp.paidsync.ai`. Through it Claude gets to your ad accounts, such as Google Ads, Meta, LinkedIn, TikTok and Microsoft Advertising, and to GA4, Tag Manager, Search Console and Merchant Center. The plugin's marketplace page shows the connector among its included items, next to the skills.